An operations engineer maintains a warehouse-reporting agent built on Claude Managed Agents. Each time she needs to see which sessions exist or clean one up, she writes a throwaway script inside the application's repository.

Listing, fetching, archiving and deleting sessions are operations and inspection calls, typically made from a terminal instead of application code. The `ant` CLI covers them under `beta:sessions`, with `$SID` holding a session ID:

```sh
ant beta:sessions list --transform '{id,title,status,created_at}' --format jsonl
ant beta:sessions retrieve --session-id "$SID"
ant beta:sessions archive --session-id "$SID"
ant beta:sessions delete --session-id "$SID"
```

Listing is paginated, and the command above picks out `id`, `title`, `status` and `created_at` in JSONL format. `retrieve` fetches a single session by ID. `archive` makes it read-only irreversibly, while `delete` permanently removes the session along with its event history, container and checkpoints.